A due-diligence tool for investors uses a multiagent session in Claude Managed Agents, where several threads research different companies at the same moment. To estimate the charge for running time, the developer timed each thread and added the durations together. The result came out larger than the running time that the platform reported, and she suspected a bug.

The platform's number is in `active_seconds`, a field of the `session.usage` event that reports the session's cumulative usage. When threads run concurrently, `active_seconds` counts their overlapping time once. Two threads that are both active through the same 60 seconds contribute 60 seconds to it, while her method would record 120.

Session runtime cost is priced on `active_seconds`, so it is the value her estimate should use. She can drop the per-thread stopwatch and read the field from `session.usage`.